**`AnthropicIoException`, `APIConnectionError` and `APIConnectionException`**

`AnthropicIoException` in the Claude API Java SDK is thrown for a connection failure, a client timeout (the SDK stopped waiting) or a connection that drops in mid-stream. Ruby's `APIConnectionError` spans those same three cases, and Ruby adds `APITimeoutError` for the timeout alone. PHP's `APIConnectionException` is narrower. It handles a failure before a response arrives or a client timeout, and it excludes a drop in mid-stream.

```java
try {
    // Claude API call or stream
} catch (AnthropicIoException e) {
    // connection failure, timeout or mid-stream drop
}
```